**Worked example: a weekly business review with the Type plugin**

Suppose a marketing lead has to prepare a weekly business review, and her team uses Type, a shared workspace that connects to Claude through a plugin in the Claude marketplace. Each step below uses a capability that Type's listing describes.

1. She signs in and selects her Type organization. From that point, access follows the organization she chose and the permissions she already has.
2. To catch up, she asks Claude to search the team's discussions for the week's decisions. The listing says this kind of catch-up comes with links to the original threads, so she can open the conversation behind a decision.
3. Next she asks Claude to bring together data from the team's connected tools. Weekly business reviews are one of two uses the listing names for this, and campaign analysis is the other.
4. Claude writes the review as a shared document in her Type workspace. The plugin supports updating shared documents as well as creating them, so the same document can be revised later.
5. Wanting a view the team can return to, she asks for a dashboard. Building apps and dashboards is among the plugin's stated capabilities.
6. Because the review comes around every week, she has Claude set up a recurring workflow in the workspace.

According to the listing, work done this way stays organized in Type's Spaces and Channels, where her teammates can find it and build on it.